# Design note: organizing a large migration in Claude Code

**Context.** We need to migrate a large codebase and want the findings verified before anyone reads them. Claude Code offers two ways to work outside the main conversation.

**Option A: subagents.** These are workers that Claude spawns, each reporting a summary back to the spawning conversation. Claude picks what runs next one turn at a time. When Claude gives subagents names at spawn time, those named subagents can exchange messages. The approach is meant for quick, focused jobs such as reviewing a file, verifying a claim, or researching a question.

**Option B: a dynamic workflow.** Claude writes a script, and that script determines what runs. It drives many subagents in the background and delivers a single result.

**Decision.** The migration goes to a dynamic workflow. It is more than a handful of subagents can cover, and we want cross-checking, which are the two conditions that favor a workflow. The same reasoning would apply to a codebase-wide audit or to a plan drafted from several angles. To begin, an engineer asks for a workflow in the prompt.

**Follow-up checks.** Spot reviews of individual migrated files remain subagent work. Our migration guidelines already exist as a skill, a reusable set of instructions, and there are two ways to use it in isolation. A custom reviewer subagent can have its own instructions and preload the skill through its `skills:` field. Alternatively, the skill can set `context: fork` so that it runs in an isolated context. We chose the custom subagent because the reviewer needs directions of its own in addition to the guidelines.